After a teammate tidied some prompt wording and changed `<response>` to `<draft>`, Aisha's museum-label generator stopped picking up the text it was supposed to save. Her Python project is based on the Claude Cookbook's orchestrator-workers recipe, in which a planning LLM defines subtasks and worker LLMs complete them.

The recipe depends on an agreement between prompts and code. Both the orchestrator prompt and the worker prompt display the exact XML format to return, which is what makes parsing reliable. The tag names in those prompts are the same strings passed to the `extract_xml` helper:

```python
analysis = extract_xml(orchestrator_response, "analysis")
tasks_xml = extract_xml(orchestrator_response, "tasks")
worker_content = extract_xml(worker_response, "response")
```

The orchestrator prompt shows `<analysis>` and `<tasks>`, and the worker prompt shows `<response>`. Aisha can either restore `<response>` in the worker prompt or change the third call to `"draft"`. Any tag renamed in a prompt needs the same rename in the code.